**File tour: what sits in the `mcp-tunnel` directory**

After working through the MCP tunnels quickstart for Claude Platform, a developer has a small directory of files. MCP tunnels, which are in research preview, connect Claude to a private MCP server, and these files drive the local Docker Compose version of that setup.

`hello_server.py` is the sample MCP server, written in Python:

```python
from mcp.server import MCPServer

mcp = MCPServer("hello-server")


@mcp.tool()
def hello(name: str = "world") -> str:
    """Say hello to someone."""
    return f"Hello, {name}!"


if __name__ == "__main__":
    mcp.run(transport="streamable-http", host="0.0.0.0", port=9000, stateless_http=True)
```

`config/mcp-proxy.yaml` configures the proxy container. It holds `listen_addr: ":8080"`, the `tunnel_domain`, a `tls` block with `cert_file: /data/tls.crt` and `key_file: /data/tls.key`, and a `routes` map. Its single entry, `echo: http://hello-mcp:9000`, is how the name `echo` leads to the Python server on port 9000, at the address `https://echo.<your-tunnel-domain>/mcp`.

`data/tls.crt` and `data/tls.key` are the server certificate and key with which the proxy terminates inner TLS. A certificate authority (CA) under the developer's control signs that certificate.

`data/ca.crt` is the CA's own certificate, and it is the file that goes to the Claude Console. On the tunnel detail page, **Add certificate** accepts an upload or pasted contents, after which the **Needs certificate** badge beside the tunnel's name disappears.

`docker-compose.yaml` hands the configuration and certificates to the `mcp-proxy` service, which runs `us-docker.pkg.dev/anthropic-public-registry/images/mcp-proxy` pinned by sha256 digest. Both mounts are read-only:

```yaml
volumes:
  - ./config/mcp-proxy.yaml:/etc/mcp-gateway/config.yaml:ro
  - ./data:/data:ro
```

The second mount is why the proxy configuration refers to paths beginning with `/data`.